A weather-data startup on Google Cloud is pointing its self-hosted Claude Managed Agents server at the `vertex` provider. The developer's earlier AWS setup never named a location, so she is unsure what to fill in.

`inference.region` (`CMA_INFERENCE__REGION`) applies to `bedrock` and `vertex` only, and the two treat it differently. With `bedrock` it is the AWS Region, and without it the server uses the Region that the AWS SDK's default chain finds. With `vertex` it is the location in Google Cloud's Agent Platform, and it is required.

`inference.project_id` (`CMA_INFERENCE__PROJECT_ID`) is `vertex` only and names the Google Cloud project that calls are made in. It is required unless the Google credential names a project. Hers doesn't, so she sets both, replacing the placeholders:

```yaml
inference:
  provider: vertex
  region: "<location>"
  project_id: "<project>"
```

Neither setting has a default.